A client of Claude Managed Agents on Amazon Bedrock (beta) can tell from the session stream that the agent is advancing by extended thinking, though the event that reports this does not include the reasoning. All it provides is a `type`, an `id` and a `processed_at` time. The object is `BetaManagedAgentsAgentThinkingEvent`, and its type value is `agent.thinking`.